**`OTEL_METRICS_INCLUDE_REPOSITORY` in Claude Code**

`OTEL_METRICS_INCLUDE_REPOSITORY` is an environment variable that controls whether Claude Code adds repository identity to its OpenTelemetry metrics and events. It defaults to false and requires Claude Code v2.1.269 or later. When it is `true`, exports carry `vcs.*` attributes describing the session's repository, which lets a shared collector attribute usage per repository. Only the exporters you configure receive these attributes, because Anthropic's telemetry excludes every `vcs.*` key.

```bash
export CLAUDE_CODE_ENABLE_TELEMETRY=1
export OTEL_METRICS_INCLUDE_REPOSITORY=true
claude
```